**We're porting our enforcement monitor to Claude Platform on AWS. Same logic should carry over, right?**

Not safely. On Claude Platform on AWS, don't rely on `enforcement_status` and `enforcement_actions` to report enforcement actions, meaning restrictions or bans that Anthropic places on a user profile.

Reporting there is inconsistent rather than absent. A user profile can show an open action, or it can show `unrestricted` with an empty `enforcement_actions` list while an action is open. A clean reading therefore doesn't establish that the end customer has no restriction or ban. If a request carrying the profile's ID is refused and you ask Anthropic about it, include the request ID and the user profile's ID.